**Writing an Outcomes rubric that demands evidence**

A rubric for Outcomes in the Claude Managed Agents beta spells out what "done" looks like and how to verify it, and it must make the grader agent produce evidence. If it does not, the grader approves whatever it is shown. For a research brief with citations, an evidence-forcing rubric has the grader fetch every cited URL, search each page for the quoted string, and confirm that the quote supports the claim it is attached to before passing the work.